How soon must a museum's exhibit-planning tool copy out an agent's label drafts? Its developer needs a deadline for each way a session can wind down. The tool runs self-hosted Claude Managed Agents on Docker Compose, where each session's files live in a `/workspace` volume that the stack removes, files included, on this schedule:

| Session state | Volume removed |
| --- | --- |
| Archived | Within about 1 hour |
| Deleted | Within about 2 hours |
| Idle, no tool call waiting | 7 days after the last turn |
| Ended by a failure, even if archived | 7 days after the last turn |

One case has no deadline. While a session waits for the client or a worker to answer a tool call, for example while a curator decides on a request, it keeps its volume for as long as the wait lasts. The developer therefore retrieves the label drafts before archiving or deleting a session.